# Claude Tag billing: questions from a finance reviewer

Claude Tag is Claude in Slack channels, offered on Team and Enterprise plans.

**What draws on our usage balance?**
Channel work and group DM work do, up to a monthly spend limit. One-to-one direct messages from a person with a connected Claude account don't; they bill to that person's seat along with their other claude.ai usage.

**Do we pay for people with no connected Claude account?**
For a limited time. A workspace member who isn't a Slack guest can DM Claude Tag one-to-one on your balance until 50 sessions, $50 of usage (or your default limit for channels, when lower), or 7 days, whichever arrives first. The days count from their first such DM or from starting the daily briefs Claude Tag offers. Claude Tag then asks them to connect an account.

**Where are the limits?**
They are on the Usage page, not the Claude Tag settings page. It lists the month's organization-wide limit, the default for channels without their own, and each channel's spend against its limit or the default. `No spend limit` with no usage bar marks a channel whose limit is set to none, leaving only the organization-wide limit.

**Does our discount stretch the limit?**
No. Enforcement uses list price and resets monthly; negotiated discounts apply on the invoice.

**Why does some usage show $0.00?**
Promotional-credit usage displays that way on the Usage page. Use the Analytics page's List price column.

**Can we see cost per person?**
Spend is displayed by channel. On Enterprise, the Analytics API's cost endpoint returns per-user rows when grouped by `claude_tag_user_id`. Mapping each channel to one team turns channel rows into team reports and channel limits into team budgets.